An office manager has a scheduled Cowork task that prepares the weekly supply order through an MCP connector. One morning the task has finished without submitting the order. When she runs it herself, the notification for that step gives her no way to approve it.

The connector's server marks the submit tool as needing a person. Claude Desktop v3.6556.1 (2026-10-22) changed how Cowork handles MCP tools marked this way: they ask only on the card inside the app. Their notifications have no Allow button, and scheduled tasks go on without those calls.

To get the order submitted, she runs that step while she is at the app and approves it on the in-app card. The scheduled task can still do the preparation on its own.